After an upgrade to a smarter model, a systems administrator gets a request to widen what the company's assistants are allowed to touch. How has another firm handled this? Charlie Flanagan, Chief AI Officer of Balyasny Asset Management, said in an interview Anthropic published on September 17, 2026 that security at his firm did not fundamentally change with Claude Fable 5, and that its controls had been a day-one priority. His reasoning: "A more capable model does not receive broader authority simply because it can reason or plan more effectively." At Balyasny, models can use only the tools and data sources approved for that user and task, and they cannot grant themselves more access. Investment judgment and accountability remain with people.